**Questions and answers about the Stack Internal plugin for Claude**

*Who makes the Stack Internal plugin, and where is it listed?*
Stack Exchange, Inc. makes it. The plugin has its own listing in the Claude marketplace, where it appears with the tagline "Access trusted knowledge".

*Under which category does the marketplace place it?*
Stack Internal is categorized as Reference docs.

*What does the Verified label on the listing mean?*
Verified is the plugin's developer tier in the Claude marketplace. According to the marketplace, a plugin with that tier comes from a developer whose identity Anthropic has verified, and Stack Internal holds it. The subject of the verification, as the marketplace words it, is the developer's identity.

*When is the plugin's search meant to be used?*
Among the items included with the plugin is a component whose name is simply `search`. Its description gives four kinds of subject matter that call for searching Stack Internal, all tied to the user's own organization: knowledge, policies, technical decisions and documentation.

*Does a question have to fall under one of those four subjects?*
No. The description of `search` adds a separate condition, which is met when the user explicitly asks to look something up in Stack Internal. Either a question about the organization's knowledge, policies, technical decisions or documentation, or a direct request for a Stack Internal lookup, matches the description.